**Why the same attribution steps don't carry over between clouds**

One cloud offering of Claude reads an end customer's ID from a header, while another expects it in the body. One needs accounts linked in advance, while another needs no link when its own organization created the profiles. These differences exist because user profile setup is specific to each cloud platform. Before attributing requests to end customers, find out for your platform which organization holds the user profiles, what must be linked to it first, and where a request carries the user profile ID.